`--kill-session-after-min` is a backstop flag for Claude Code self-hosted runners (public beta, Team and Enterprise plans) that should be set alongside `--release-idle-session-min`. The release flag only acts on sessions that count as idle, and some sessions don't. One example is a session whose turn has ended and that isn't waiting on its user but still has a background task running. While a session doesn't count as idle, it keeps its runner slot past the idle limit.